**Code Review cost broken down per pull request**

An admin who wants to know how many reviews each pull request received, and what they cost, can get that from Code Review admin settings. The CSV covers a chosen range of dates and lists every pull request reviewed in it on a row of its own. This breakdown arrived with Claude Code 2.1.353 (December 18, 2026), as a cost CSV choice named "Pull request".